**Reading Claude Code session data from a script**

A script that needs the contents of a Claude Code conversation should use `/export` or a script interface, such as `claude -p --output-format json`, hooks, the Agent SDK, or a follow-up prompt sent to an existing session:

```bash
claude -p --resume <session-id> --output-format json "summarize what we changed" | jq -r '.result'
```

Parsing the stored session file yourself is risky, because its layout is internal and any Claude Code release can change it. That file is the JSONL transcript, whose lines are JSON objects holding messages, tool uses and results, records of requests to the model, and metadata.